Custom labels of a platform's own choosing can be attached to a Claude API user profile when it is created. Up to 16 key-value pairs fit; a key may run to 64 characters and a value to 512. Empty strings and non-string values are not allowed as values. This free-form data is sent in the optional `metadata` body parameter of `POST /v1/user_profiles`.